**Credit that runs out before a request versus during a reply**

When a linked customer already has no credit as a Claude API request arrives, Claude Platform linked billing (beta) answers `linked_organization_spend_limit_reached`. A different code covers credit exhausted partway through a reply, a suspension that cuts a reply, and an organization that Anthropic can't bill from the outset, such as a suspended one. Without streaming, the early and mid-reply cases share HTTP `402`, so cover both remedies: have the customer buy credits and review their Claude account and billing status with Anthropic. That second code is `linked_organization_billing_unavailable`.